# Design note: network and filesystem limits as managed policy

Claude Desktop on 3P hands its configuration keys to a Code session in one of two ways. Some are passed directly to the Claude Code process. Others are translated into Claude Code managed settings and supplied as policy. Policy keys take precedence over user and project settings, yet a separate Claude Code policy, if one is deployed, can replace them. The keys below follow the policy route.

**Network.** `allowedEgressHosts` yields three things: a network sandbox restricted to your hosts, `allowManagedDomainsOnly`, and `WebFetch` allow rules for the same hosts. The `WebFetch` rules only allow; they don't block other hosts. Entries that are objects can apply differently.

**Filesystem.** `allowedWorkspaceFolders` yields a filesystem sandbox for shell commands. Its roots take a second path as well: they are passed as `additionalDirectories` at launch, and that part always applies, whatever the managed-settings precedence.

**Related controls.**

| Key | Policy produced |
| - | - |
| `blockReadsOutsideWorkingDirectories` | `permissions.blockReadsOutsideWorkingDirectories` |
| `userPluginMarketplacesEnabled` set to `false` | A `strictKnownMarketplaces` allowlist |
| Argument-scoped `builtinToolPolicy` rules, such as `Bash(curl *)` | One `permissions.ask` rule for each rule set to `"ask"` |

**Limits to design around.** Neither the network sandbox nor the filesystem sandbox runs on every device. On devices where they do run, hooks, local MCP servers, mods and other processes run outside them, so a host list or folder list does not confine those processes.